# Worked example: a second test case from the same plan

This example follows the Claude Cookbook recipe for synthetic test data, a Python notebook that calls the Claude API with `MODEL_NAME = "claude-sonnet-5-5"`. The template under test is a support chatbot for the fictional Acme Corporation. One test case already exists, and `planning_text` holds a hand-edited plan, which is a written description of what realistic variable values look like.

After the first test case was parsed into a dictionary of variable names and values, it was recorded as an example, and the notebook's generation helper ran again:

```python
USER_EXAMPLES.append(extracted_variables)
result = get_test_data(prompt_template, USER_EXAMPLES, planning_text)
```

The second call therefore saw the first test case as an example. The plan was unchanged, because the parsing code stores a plan from the response only under `if planning_match and not planning_text:`, where `planning_match` is the regex match for a `<planning>` block.

| | First test case | Second test case |
|---|---|---|
| Company | Acme Corporation | Acme Corporation |
| Format | Sectioned Q&A | Sectioned Q&A |
| Return window | 30 days | 45 days |
| Restocking fee | $7.95 over 50 lbs | $9.95 over 40 lbs |
| Product in the question | Acme Rocket Skates | Acme Anvil Boots |

The company and layout carried over, while the policy knowledge base and the customer question were new.

Both cases include the edge-case details, exceptions and conditions, that the plan says make a test more useful. In the second, the customer is about 5 weeks past ordering but has worn the boots, and the policy makes used items ineligible for refund. The plan also expects the bot to handle questions that the policies cover fully, partly or not at all.